Keeping SDK-run custom tools available with no idle timeout in a Claude Managed Agents session takes one option in TypeScript: `maxIdleMs: 0`. It is passed along with the `tools` list (here `runTests`, made with `betaZodTool`). Iterating the returned object drives it and yields each call, with `isError` flagging a failure and `name` saying which tool. Calling `runner.abort()` stops it. The method is `client.beta.sessions.events.toolRunner`.

```typescript
const runner = client.beta.sessions.events.toolRunner(session.id, {
  tools: [runTests],
  maxIdleMs: 0,
});
for await (const call of runner) {
  if (call.isError) console.error(`${call.name} failed`);
}
```